Sweep mode of the policy-monitor skill, in the ai-governance-legal plugin of Anthropic's claude-for-legal repository, tells Claude to scan the outputs folder for files created since the last sweep. From each file Claude is to extract the approved practices and diff them against current policy commitments and the use case registry, which lists approved, conditional and never use cases. For every gap, the instructions are to quote the current policy, describe the gap and draft suggested language. Use cases found in the outputs but missing from the registry are flagged.